**Choosing the right Grafana alerting path**

Reading the state of alert rules in Grafana means using the Prometheus-compatible read endpoints under `/api/prometheus/{am_name}/api/v1/`. Alertmanager-compatible calls go under `/api/alertmanager/{am_name}/api/v2/`, and unified-alerting provisioning happens under `/api/v1/provisioning/`. In the two paths that contain `{am_name}`, an external Alertmanager is selected by its datasource UID, while the word `grafana` selects the built-in one. This layout is documented in the endpoint reference of the grafana-api skill, from Anthropic's claude-tag-plugins repository.